**My lead says any fix that doesn't lower the drop count is dead code and should be backed out. True for preserved-thinking work?**

That rule would throw away correct fixes. On Claude API models with preserved thinking, such as Claude Sonnet 5.5, thinking blocks are invalidated by any edit to the history before them. If a conversation's first-break pair (the two requests where reasoning was first lost) holds three edits and you repair one, the other two are still there, and the drop count cannot move while any edit remains. The replay probe, which measures dropped blocks end to end, will show the same breaks as before.

Read the pair diff from `prefix_diff.py` instead. If the line attributed to your edit is gone, the fix worked and reverting it would be a mistake.